**Counting input tokens for aborted requests on Amazon Bedrock**

When a request was aborted, the Claude apps gateway on Amazon Bedrock once worked out its input tokens by sending a one-token request. The Claude Code 2.1.260 release on September 3, 2026 replaced that method with CountTokens, a free AWS API. The new method came with a requirement: the permission `bedrock:CountTokens` had to be granted.